**Prompt review: an account health request for Claude Cowork**

A customer success manager drafted this prompt for Claude Cowork:

```text
How is Northwind doing, and what should I do about it?
```

The reviewer proposed this replacement:

```text
From the usage data, open Zendesk tickets, NPS responses, and success plan for Northwind, write the account health summary to the account folder: call it red, yellow, or green with the reason in one or two sentences, then the two actions to take this week.
```

**Comment 1: no sources are named.** The draft leaves open which evidence counts. Listing usage, tickets, NPS (Net Promoter Score) responses and the success plan together has Cowork weigh health across product, support, sentiment and goals, rather than on whichever dashboard you checked last. Keep the success plan and the usage export in the working folder that Cowork is pointed at, so that health is measured against the goals you actually agreed with the customer.

**Comment 2: the answer has no fixed shape.** "How is Northwind doing" leaves room to hedge. A closed set of answers, here "red, yellow, or green", makes Cowork commit to one status.

**Comment 3: nothing asks for justification.** The words "with the reason" attach an explanation to the status, which makes the call defensible when leadership asks about it.

**Comment 4: the action list is unbounded.** "What should I do about it" invites a backlog of everything that could help. Saying how many items you want, two actions for this week, limits the output to what you will actually do before Friday.